Fewer, fuller reports are the better way to pass along a slow tool's output. An application on the Claude Messages API gathers whatever the job produced since the last request and places it in a single `tool_result` block that keeps `status: "running"`. The reason is cost: one request, plus one response from Claude, is spent on each report. In async tools, the feature that lets Claude keep working while a call is unfinished, such a report is a progress update.